Priya looks after Linux desktops at a research institute. A physicist reports that her key passphrase no longer gets her into the compute server from Claude Desktop. The card says "This computer won't start Claude's SSH sign-in helper", and the details include `spawn EACCES`.

The helper is the program that displays the OpenSSH client's prompts, and the operating system has blocked it. On macOS and Linux, the fix is to allow `claude-ssh-askpass` in the folder named under **View details**, then have the user try again.

Because this is Linux and the error is `spawn EACCES`, Priya makes one additional check: the folder named in the details must not be mounted `noexec`. Until the helper can run, password, one-time code, and passphrase sign-ins fail, and Claude Desktop can't reconnect by itself with a saved password.